A developer of a Claude-based in-game hint system is drafting a proposal to reduce generated text through prompt changes, and wants a figure to put in it.

One data point exists: a customer self-reported cutting output tokens by about 11% through output-token prompting, with quality flat or up. Output-token prompting means editing the prompt so that the model generates fewer tokens. The figure is a practitioner report and not a benchmark measurement, and the proposal should label it that way.

It suggests that a modest cut without quality loss is possible, which matters for a latency-bound product where streamed tokens are directly felt as waiting time. The number to rely on comes from the game's own eval. The developer establishes the noise level with repeat runs of the unchanged configuration, then compares output tokens and quality after the edit.